On his work laptop, Andre has the environment variable `CLAUDE_CODE_DISABLE_NONESSENTIAL_TRAFFIC` set. Yesterday he started a refactoring task in a Claude Code cloud session, and today he wants to check on it from his editor. Claude Code in VS Code answers with this message:

```
Cloud sessions are unavailable while CLAUDE_CODE_DISABLE_NONESSENTIAL_TRAFFIC is set
```

The text names the cause. While that variable is set, Claude Code in VS Code doesn't offer cloud sessions, so repeating the attempt in the editor brings the same result.

The fix that goes with this message is to use the web: Andre opens his cloud sessions at [claude.ai/code](https://claude.ai/code) in a browser and finds the refactoring task there.